Sometimes a newer proposal takes the place of an older one in the Model Context Protocol (MCP) change process. The older Specification Enhancement Proposal (SEP), the one that was replaced, then has the status Superseded. A reader who meets that label on a SEP knows that a newer SEP exists as its replacement. Of the eight SEP statuses, Superseded is the one defined by replacement.